**`created_at` and `updated_at`**

On items from the Anthropic Terraform provider's `anthropic_beta_bedrock_memories` data source, `created_at` records when a memory was created and `updated_at` records when it was last changed. Both are strings in RFC 3339 format. To find out who made the last change, look at `created_by` on the memory version that the item's `memory_version_id` field references.